In a code review for a sailing school's lesson bot, one engineer objects to a second reuse marker that separates stable course material from a daily tide note. He assumes that each marker carries a fee.

Those markers are `cache_control` breakpoints in Claude API prompt caching, and they add no cost. Charges come from three things:

- Cache writes: new content written with the 5-minute TTL (lifetime) costs 25 percent more than base input tokens.
- Cache reads: cached content costs much less than uncached input, at a price that differs by model.
- Regular input tokens: any uncached content.

The bill depends on what is actually cached and read, however many breakpoints exist. Breakpoints, up to 4 per request, control which sections can be cached independently, so the second one lets the course material be reused when the tide note changes.